A founder has promotional credits sitting in her Claude Platform organization. She's about to let a meeting-notes product, built on the Claude API, charge its usage to her account, and she hopes the credits will cover the cost.

They may not. The arrangement is linked billing, which Anthropic announced in beta on November 17, 2026; it bills a customer's usage of a product to that customer's Claude Platform organization. Some promotional credits can't pay for requests that are billed to a customer through linked billing.

Anthropic's wording is "some," so the restriction isn't stated for every promotional credit. The founder shouldn't count on her balance covering the meeting-notes requests when she plans her spending. She can also set a monthly spend limit for the product, though that limit isn't exact.